**Claude Science desktop app on Windows: first launch**

The Claude Science desktop app on Windows opens from the Start menu or the desktop. On first launch it sets up the sandbox and downloads its app window engine, about 150 MB, from `downloads.claude.ai`. Both happen before the window appears, so the first start takes longer than later ones, and a notice shows progress. Once the window is open, the starter Python and R environments continue setting up in the background for several minutes. The app has closed: access ended on December 16, 2026 (January 8, 2027 for Enterprise), and Claude Science is now in Claude.